"Agent Battle: Mine the Most Diamonds in 45 Minutes" is a Code with Claude session listed on claude.com. The listing describes it as a head-to-head agent build-off in which everyone works on a shared game harness. Each participant builds an agent and submits runs. Scores and a live game feed stream to a leaderboard shown on the big screen, and the challenge put to participants is to build the top-performing agent in the room.